**Q: My `SKILL.md` says `name: dcf-analysis`, and the upload returned an ID starting with `skill_01`. Which of the two becomes the folder name inside the code execution container?**

The name does. When a Messages API request lists an Agent Skill in its `container` parameter, the Skill's files are copied to `/skills/{skill-name}/`. For a custom Skill, `{skill-name}` is the `name` field in the `SKILL.md` frontmatter, so your files land in `/skills/dcf-analysis/`. For an Anthropic Skill it is a name such as `pptx`, which gives `/skills/pptx/`.

The `skill_01...` ID has a different job: it is the `skill_id` value that identifies the custom Skill in the request. It plays no part in the directory path.